`client.beta.vaults.credentials.mcp_oauth_validate` is the Python SDK call that checks an `mcp_oauth` credential, an OAuth credential for an MCP server kept in a Claude Managed Agents vault (beta). The credential ID goes first as a positional argument, and the vault that holds it is passed as the `vault_id` keyword. The returned object has a `status` attribute containing one of three strings.

```python
validation = client.beta.vaults.credentials.mcp_oauth_validate(
    credential.id,
    vault_id=vault.id,
)
print(validation.status)  # "valid", "invalid", or "unknown"
```